**Keeping recent turns without rewriting history**

A developer on Claude Fable 5.1 wants to summarize in the background, or to retain a tail of recent turns, while leaving already-sent history unedited so that preserved thinking stays valid. The first step is to check the Compaction and preserved thinking page for the models and platforms that are supported. Where it is available, the Claude API feature that gives both designs an append-only form is on-demand compaction, beta `compact-2026-09-04`.